**Q: One of my households doesn't have a financial plan yet. I assume the prep doc will flag probability of success as pending, like a broken connection?**

It won't. The `/pre-meeting` skill in Anthropic's Claude for Financial Advisors plugin treats "no plan on file" as a normal, informative answer from a planning connector that is working. Net worth still comes back and still goes in the prep document. Probability of success and goals are marked not applicable for that household rather than left blank. The skill rules out three other treatments of an absent probability of success: showing it as zero, dropping it silently, and marking it pending. A "pending" label would send you chasing a connector problem when the connector has given an honest answer.